Four HR partners at a hospitality group give managers slightly different answers because each keeps a personal copy of the handbook. Their director wants everyone on one version, but one partner asks whether colleagues would be reading her conversations with Claude.

Sharing a Claude project solves the version problem. A project stores files and instructions that every chat in it uses, and on Team and Enterprise plans it can be shared so all partners work from the same handbook and the same rules. The partner's chats stay hers: other members can't see a person's chats in the project unless that person shares them. Files are different. Members can open every file in the project, so pay, health, and performance details about a person should be left out of it.